**Q: Our parser reads the `call_log` and `call_path` arrays from Zoom Phone. A coworker says both share one deprecation date, later than the v1 API's. Is she right?**

She is. According to the Zoom Phone deprecation notes in the Zoom plugin for Claude (partner-built, in the anthropics/knowledge-work-plugins repository), the legacy `call_log` array has a deprecation date of November 2026, and the legacy `call_path` array has the same date, November 2026. The notes extract this timeline from the docs. They list the array fields separately from the legacy Call Logs API (v1), whose full deprecation date is April 2026, and the legacy Call Log webhooks (v1), whose date is May 2026.